**Reading tool arguments and returning text in C#**

When a C# tool needs the values that Claude supplied, it looks them up by name: `toolUse.Input["location"].GetString()` for a string, or `toolUse.Input["a"].GetDouble()` for a number. To answer with text, it passes a string to `Task.FromResult<BetaToolResultBlockParamContent>`. In the Claude C# SDK's beta tool runner, which executes tools automatically, this logic lives in a two-parameter lambda assigned to the `Run` member of the tool object, a `BetaRunnableTool`.

```csharp
Run = (toolUse, _) =>
{
    var location = toolUse.Input["location"].GetString();
    return Task.FromResult<BetaToolResultBlockParamContent>(
        $"Weather in {location}: 20°C, sunny"
    );
},
```